**Q: I'm new to administering Claude Tag. In Slack it told us the channel is shared across multiple workspaces and it can't verify whether there are guests. The message says nothing about a missing install. What should we do?**

Use a Slack channel that belongs to a single workspace. Claude Tag's guest check has two versions of this refusal, and the fix depends on which you got. If the reply says the channel is shared with a workspace Claude hasn't been added to, a Slack org admin adds the Claude app there. Yours doesn't say that, so move the work to a single-workspace channel. Choose carefully: a channel created at the Enterprise Grid organization level counts as shared even when it appears in only one workspace's sidebar.